**We package Claude Code ourselves and set DISABLE_AUTOUPDATER=1, yet people can still run `claude update`. What did we miss?**

`DISABLE_AUTOUPDATER` stops only the automatic background updates and leaves manual `claude update` working. The stricter variable is `DISABLE_UPDATES`. Set to `1`, it blocks all Claude Code updates, including manual `claude update` and `claude install`. It is meant for exactly your situation: distributing Claude Code through your own channels when users should not self-update. In a `settings.json` file it goes under the `env` key:

```json
{
  "env": {
    "DISABLE_UPDATES": "1"
  }
}
```

Claude Code reads variables from the settings file directly, so the value applies however `claude` was launched.